Blocked requests and the end of internal-only access can follow right away from one change in the Verification Portal during setup of Enterprise Frontier Safeguards (beta, Claude Platform): switching an organization to **Customer use**. Reversing that switch to **Internal use** isn't self-service. The same is true of removing the record that an organization doesn't process protected health information (PHI), and both cases go to Anthropic support.